Someone on a fitness-coaching app's Go team wrote a helper function that maps model names typed as text onto the library's model type, with a long switch statement that gets a new case at every launch. A newer teammate wonders whether the helper is needed at all.

It is not. In the Claude API Go SDK, `anthropic.Model` is an alias for `string`, so the model is passed as its plain id. For Claude Opus 5.6 that looks like this:

```go
params := anthropic.MessageNewParams{
    Model:     "claude-opus-5-6",
    MaxTokens: 16000,
    Messages: []anthropic.MessageParam{
        anthropic.NewUserMessage(anthropic.NewTextBlock("Plan a beginner's running week.")),
    },
}
```

The string id works for every model on every SDK version, which means the team can delete the switch statement and adopt a new model without upgrading the SDK first.